Months ago, a freelance data engineer fixed his coding assistant to one older model so that it would stay the same between projects. After an update he finds a newer model selected, although he never touched the setting, and he wonders whether his configuration broke.

Nothing broke. Claude Code 2.1.68 removed Opus 4 and Opus 4.1 from Claude Code on the first-party API. Users who had pinned either of those two models, meaning they had selected that specific version, were automatically moved to Opus 4.6. His pin pointed at Opus 4.1 and he works through the first-party API, so the release switched him to Opus 4.6 with no action on his part. Anyone pinned to Opus 4 on the first-party API was moved to Opus 4.6 in the same way.